**Writes under a memory store's mount path**

The mount path is the directory under `/mnt/memory/` where a Claude Managed Agents agent works on a memory store (beta) using the standard agent toolset. Anything written beneath it is persisted to the store and kept in sync across sessions sharing that store. Other paths under `/mnt/memory/` refuse writes, as the parent directory is mounted read-only. Self-hosted sandboxes differ: the directory is a local copy that the environment worker syncs, not a live mount, so changes reach the store and other sessions only at a sync. Amazon Bedrock uses service-run memory tools in place of a directory.